**Dos and don'ts for authors of a custom hillclimb adapter**

The hillclimb eval report in the Claude API skill ships with an adapter for data arranged like `.claude/hillclimb/<flow>/`. These rules are for developers whose data is arranged differently and who must produce the hillclimb state schema (v2) themselves.

**Do** write a function that reads whatever data exists and returns a dict matching the schema, then pass it to `render.render(state)`. The one-liner for that call is in `build-report.mjs`.

**Don't** pad a `SplitScore` with made-up values. Apart from the numeric `score`, its fields are optional: the numbers `ci_lo`, `ci_hi` and `n`, and the boolean `significant`. Both of these objects fit the shape:

```json
{"score": 0.74}
```
```json
{"score": 0.74, "ci_lo": 0.66, "ci_hi": 0.82, "n": 60, "significant": false}
```

**Do** set `significant` by comparing with the baseline, since that is what the flag means. The second object above renders greyed out with a "within noise" badge, because its value is false.

**Do** supply markdown in the `content` of each transcript `Turn` whose role is `"system"`, `"user"` or `"assistant"`.

**Don't** paste the assistant's extended thinking into `content`. It has its own optional string field, `thinking`, and the report lets readers collapse it.

**Do** place an artifact on the turn that produced or consumed it, using that turn's optional `attachments: Attachment[]`. A file the model wrote or a generated plot then renders below the turn's content:

```json
{"role": "assistant", "content": "I saved the changelog.",
 "attachments": [{"kind": "text", "ref": "out/changelog.txt"}]}
```